**Q: Word banks go only on the Below worksheet, right? That's what I expected from the `k12-lesson-differentiation` skill.**

A: That is mistaken. In the social studies reference of Anthropic's `k12-lesson-differentiation` skill, word banks appear by default on all three tiers, Below, At and Above proficiency level. The default comes from rule R8 (UDL), which requires vocabulary support across every tier, and the reference says not to restrict word banks to Below only. Their purpose is also limited: a word bank holds discipline-specific vocabulary, and it is not a menu for choosing the argument or the answer.